A UX designer dislikes that people must jump out to a browser to approve her team's Zoom app. She asks the developers whether approval can stay inside Zoom.

The zoom-apps-sdk skill in the partner-built Zoom plugin for Claude calls In-Client OAuth the best user experience for authorization, because it needs no browser redirect. The app gets a `codeChallenge` and `state` from its own backend and passes them to `authorize()` in the Zoom Apps SDK. It listens for the `onAuthorized` event, then sends the returned `code` and `state` to the backend for token exchange:

```javascript
const { codeChallenge, state } = await fetch('/api/auth/challenge').then(r => r.json());

await zoomSdk.authorize({ codeChallenge, state });

zoomSdk.addEventListener('onAuthorized', async (event) => {
  const { code, state } = event;
  await fetch('/api/auth/token', {
    method: 'POST',
    body: JSON.stringify({ code, state })
  });
});
```